# Self-test: endpoint URLs for Claude API OpenTelemetry destinations

A destination is where the Claude API sends OpenTelemetry spans. Each item describes an entry in the Claude Console's **Add destination** form. Decide whether it works, then read the answer.

**1. OTLP endpoint URL: `https://gateway.example.com/otlp`**
Correct. A path prefix is allowed. The API appends `/v1/traces`, so spans go to `https://gateway.example.com/otlp/v1/traces`.

**2. OTLP endpoint URL: `https://gateway.example.com/otlp/v1/traces`**
Wrong. The field takes the base HTTPS URL only. Drop `/v1/traces`, because the API adds that part.

**3. OTLP endpoint URL built on the server's IP address**
Wrong. The URL needs a hostname.

**4. An OpenTelemetry Collector on its default OTLP/HTTP port**
Wrong. The default is port 4318, and a destination must be an HTTPS URL on port 443. Reconfigure the receiver to accept HTTPS on port 443, or front it with a load balancer or reverse proxy.

**5. The platform takes traces at `https://gateway.example.com/custom/traces`**
Enter that full URL as the optional **Traces endpoint URL**, found under **Advanced** in the **Traces** section. When it is set, the API uses it instead of the base URL plus `/v1/traces`.

**6. Traces endpoint URL on a different host from the OTLP endpoint URL**
Wrong. Both URLs must have the same host.

**7. The form shows neither URL field**
A listed platform is selected as **Provider**, so the Console asks for that platform's details, such as an API key, instead of **OTLP endpoint URL**, **Request headers**, and **Traces endpoint URL**. Those three fields are the ones to fill in when **Custom** is chosen for an unlisted platform.